**`CLAUDE_CONFIG_DIR`**

`CLAUDE_CONFIG_DIR` is an environment variable that moves Claude Code's storage away from the default `~/.claude` directory. The move includes session transcripts, the JSONL files in which Claude Code saves each conversation and which otherwise live under `~/.claude/projects/`. The following launch keeps Claude Code's data under `/srv/tenant-a`:

```bash
CLAUDE_CONFIG_DIR=/srv/tenant-a claude
```